**Questions and answers: what Superhuman Mail can do from Claude**

*Which services does the Superhuman Mail plugin work with?*
According to its Claude marketplace listing, the plugin lets users build workflows across three services: Gmail, Outlook and Google Calendar.

*Is it limited to one mailbox?*
No. Users can manage multiple Gmail and Outlook accounts from Claude. The listing's sample request for this is "add maya@acme.xyz to Superhuman Mail".

*What actions are available?*
The listing names searching inboxes and calendars, drafting replies, checking Read Statuses, sending email and scheduling events. It also names follow-up reminders, reusable Snippets that a user can add, and comments on emails shared with a team, all reachable from Claude.

*Can it actually send mail, or only draft it?*
It can send. One example from the listing asks Claude to "forward the last invoice to finance@acme.co and say it’s approved".

*How does a user learn whether a message was opened?*
Read statuses cover this. A sample prompt is "who hasn’t opened the exec dinner invite yet?" The plugin's two read-status tools are `get_read_statuses` and `get_read_status_feed`.

*What does it offer for the calendar?*
Scheduling events is among the listed capabilities, and the plugin includes two calendar tools, `create_or_update_event` and `get_availability`. Calendars can also be searched along with inboxes.